**Q: My understanding is that adding Plus AI MCP to Claude isn't enough on its own, and that I need a Plus AI account with credits. Is that correct?**

That is correct. To get started with Plus AI MCP, the PowerPoint plugin listed on the Claude marketplace, you connect your Plus AI account. Two conditions then apply to creating and editing presentations. Your account must have eligible access, and the work uses your Plus AI credits. The listing states it this way: "Presentation creation and editing require eligible account access and use your Plus AI credits." Both building a new deck and revising an existing one fall under those conditions.